A junior associate assembling a response to an erasure request notices that the internal memo has a work-product header and the two letters to the requester do not. He wonders whether that is a mistake and whether the letters can go.

In the dsar-response skill of Anthropic's privacy-legal plugin (claude-for-legal repository), the difference is deliberate. Both Data Subject Access Request (DSAR) letters, the acknowledgment and the substantive response, are external deliverables sent to the data subject, so neither carries the work-product header. Internal notes, logs and exemption analyses are attorney work product; they stay separate and get the header from `## Outputs` in the practice CLAUDE.md, which differs by user role. The letters are still drafts. A licensed attorney must review, edit and approve each, because sending commits the controller to a position, may waive exemptions and may start a regulator's clock.